**Reading a Zoom user's status over the REST API**

To find out whether a newly created Zoom user has become active, code can request that user's record and inspect its `status` field. The request is a GET to the users endpoint with the user ID in the path, authenticated by an OAuth access token in a Bearer header:

```
GET https://api.zoom.us/v2/users/{userId}
Authorization: Bearer <accessToken>
```

In the Zoom plugin (`partner-built/zoom-plugin` in Anthropic's knowledge-work-plugins repository), the user-and-meeting example wraps this call in a function named `getUser(userId, accessToken)`, which its polling loop calls on each check.